# How to Fetch an RBAC Group with curl

These steps use the Claude API's Get RBAC Group endpoint to look up one RBAC Group from a shell. They apply only to Claude Enterprise organizations, since no other organizations have access to the RBAC Groups API.

**1. Have two values ready.** The command reads the group's ID from `RBAC_GROUP_ID` and the API key from `ANTHROPIC_API_KEY`.

**2. Send the request.**

```bash
curl https://api.anthropic.com/v1/organizations/rbac_groups/$RBAC_GROUP_ID \
    -H 'anthropic-version: 2026-10-21' \
    -H "Authorization: Bearer $ANTHROPIC_API_KEY"
```

The first header, `anthropic-version`, takes a string and is listed as optional for this endpoint; the reference's example sets it to `2026-10-21`. The second header carries the API key as a bearer token in the form `Authorization: Bearer $ANTHROPIC_API_KEY`.

**3. Read the result.** The documented sample 200 response looks like this:

```json
{
  "id": "rbac_group_012rppKaSVsmTo6NqRDXQXNF",
  "created_at": "2024-10-30T23:58:27.427722Z",
  "name": "Engineering",
  "role_ids": [
    "rbac_role_016J8xVtKpDq3Wy9ZmN2hR4s"
  ],
  "source_type": "direct",
  "type": "rbac_group",
  "updated_at": "2024-10-30T23:58:27.427722Z"
}
```

This sample group is named `"Engineering"` and has a `source_type` of `"direct"`. Its `created_at` and `updated_at` values are timestamp strings, both `"2024-10-30T23:58:27.427722Z"` here. The `role_ids` field is an array of RBAC role IDs, and the one entry shown begins with `rbac_role_`.